**Writing an image block that Claude must not downsize**

To send a PNG to the Claude Messages API at its exact dimensions or not at all, begin with an ordinary image content block: `"type": "image"` and a `source` object holding `type`, `media_type` and `data`. Then add one more key next to `source`, outside it. That key is the optional `transformations` field, with `oversized_image` set to `"error"`.

```json
{"type": "image", "source": {"type": "base64", "media_type": "image/png", "data": "..."}, "transformations": {"oversized_image": "error"}}
```